A camera-rental shop's developer is about to save a long-lived Claude API key in GitHub so a pipeline can update the shop's gear-advice agent. For `ant apply` (CLI 1.30.0 or later) in CI, Workload Identity Federation is preferred: the job exchanges a GitHub OIDC identity token, and no key is stored.

```yaml
permissions:
  id-token: write
env:
  ANTHROPIC_FEDERATION_RULE_ID: fdrl_...
  ANTHROPIC_ORGANIZATION_ID: 00000000-0000-0000-0000-000000000000
  ANTHROPIC_SERVICE_ACCOUNT_ID: svac_...
  ANTHROPIC_IDENTITY_TOKEN_FILE: /tmp/gha-jwt
steps:
  - name: Fetch GitHub OIDC token
    run: |
      curl -fsS -H "Authorization: Bearer $ACTIONS_ID_TOKEN_REQUEST_TOKEN" \
        "$ACTIONS_ID_TOKEN_REQUEST_URL&audience=https://api.anthropic.com" \
        | jq -r .value > "$ANTHROPIC_IDENTITY_TOKEN_FILE"
```

`id-token: write` allows the token request, and the audience is `https://api.anthropic.com`. The identity must reach the organization and workspace recorded in the lockfile, `claude-lock.json`, because `ant apply` refuses credentials that resolve to any other.